Who owns a recurring task, how often it runs and how recently it was carried out all appear at the top of a runbook that follows the template in Anthropic's Operations plugin. Besides the task name, the header has four fields: Owner (a team or person), Frequency (daily, weekly, monthly or as needed), Last Updated and Last Run. Directly below it, Purpose states what the runbook accomplishes and when to use it. This opening comes from the plugin's `/runbook` skill.